Two requests land on an internal tools engineer's desk in one week. The design team wants a board of sticky notes that everyone in a video call edits together. The sales team wants something that works during calls with nothing shown on screen.

The Zoom plugin's In-Meeting Apps guide, in Anthropic's knowledge-work-plugins repository, has a Zoom App type for each request. A Zoom App is an app that runs inside the Zoom client during meetings. The sticky-note board fits Collaborate, which the guide describes as a shared-state app. Its key APIs are `startCollaborate`, `connect` and `postMessage`. The sales request fits a background app, which runs without visible UI and relies on events and REST API calls. For the board, the guide also points to a more detailed page, Collaborative Apps (`collaborative-apps.md`), on real-time shared state.